**Looking up one day's chat activity by project in the Claude API**

An organization that wants to see how much activity each of its chat projects had on a particular day can get that breakdown from the Claude API's organization analytics, which are in beta. The data comes back a page at a time, with a cursor used to move through the results (cursor-based pagination). The request to send is `GET /v1/organizations/analytics/apps/chat/projects`, and the API reference calls this operation Get Chat Project Usage.